The maintainer of a birdwatching field-guide app is adding an output setting to his team's wrapper script. He plans to offer "nicely formatted JSON" and assumes the option with the prettiest name is the one to pass along.

That choice would break any parser downstream. The `--format` flag of the `ant` CLI for Claude Platform accepts seven values: `auto`, `json`, `jsonl`, `yaml`, `pretty`, `raw` and `explore`. Of these, `pretty` draws a box around the response so that people can read it, and what it prints isn't JSON. Readable, indented JSON comes from `json` or from `auto`.

His wrapper should map the JSON option to `json`:

```bash
ant models retrieve --model-id claude-opus-5-6 --format json
```

He can still expose `pretty` as a separate setting for on-screen reading.